**What users get from `managedProjects`**

`managedProjects`, the key that lists administrator-prepared projects in Claude Desktop on third-party platforms (3P), gives each user their own copy of every listed project. The copy lives on the user's device and appears under **Projects**. In every task in the project, Claude gets the project's instructions; a task is a conversation in the Claude tab in which Claude has more tools than in a chat. The key works in Claude Desktop 20.10192.0 or later.